**Hybrid results in my Claude Managed Agent's MongoDB tool feel too keyword-heavy. Can I tilt them toward meaning?**

Yes, with weights. In the MongoDB Atlas cookbook for Claude Managed Agents, the Python builder `build_rank_fusion_pipeline` feeds two input pipelines into `$rankFusion` (MongoDB 8.0+). The one named `"vector"` does semantic matching with `$vectorSearch`, and the one named `"lexical"` does keyword matching with `$search`. As written, the weighting is uniform: each pipeline gets weight 1.

To bias the fused ranking, add this to the `$rankFusion` pipeline:

```python
"combination": {"weights": {"vector": w, "lexical": w}}
```

Replace each `w` with the weight you want for that branch. The keys are the names of the two input pipelines. Favor `vector` for semantic matches, or `lexical` for keyword matches.